Not every finding in a validation report has to be resolved before you submit a plugin to the Claude plugin directory. When the developer portal shows a problem that you may leave unfixed at submission, the result is a Warning. Leaving it doesn't exempt the plugin from the Anthropic Software Directory Policy, which continues to apply. When a finding is purely informational and calls for no change, the result is a Note.